**Claude Agent SDK and the prefix check**

The Claude Agent SDK can manage a conversation's history, and when it does, the developer needs no changes for the prefix check, on one condition: the system prompt given to the SDK has to stay the same. The prefix check applies to models with preserved thinking, such as Claude Sonnet 5.6, and it fails when `system`, `tools`, or an earlier message changes after Claude produced a thinking block. The system prompt comes from the developer, so the exemption stops applying if that prompt varies.